Adobe for Claude, Adobe's plugin in the Claude marketplace, edits photos either individually or in bulk. The edits that its listing names are adjusting color and lighting, blurring or removing backgrounds, straightening images, and expanding or cropping photos. Photo editing is one of the five key capabilities that the listing gives for the plugin.